**I'm setting up Workload Identity Federation between GitHub Actions and the Claude API. I assumed the `sub` in GitHub's token always ends with the branch name. Does it?**

No, that form belongs to branch pushes. The `sub` (subject) claim in a GitHub Actions identity token records both the repository and the context that triggered the run, so its ending changes with the trigger:

- Push to a branch: `repo:<owner>/<repo>:ref:refs/heads/<branch>`
- Pull-request run: `repo:<owner>/<repo>:pull_request`
- Environment-gated deployment: `repo:<owner>/<repo>:environment:<name>`

A push to `main` in `your-org/your-repo`, for instance, yields `repo:your-org/your-repo:ref:refs/heads/main`. A pull-request run in that same repository yields `repo:your-org/your-repo:pull_request`, with no branch in it. The difference matters because your Anthropic federation rule, which decides which runs may authenticate, matches against this claim.